A help-desk technician at a university receives a screenshot from a lecturer. The Claude Office add-in in Outlook for Mac failed with `Tag: 9n156`, and the dialog includes a Correlation Id. The technician wonders whether to send that identifier to Anthropic to trace the failure.

Anthropic's logs are the wrong place for it. The Entra app guide in the claude-for-msft-365-install plugin states that the Correlation Id is resolvable in the organization's own Entra sign-in logs, not in Anthropic's. The technician should copy the value and look it up in the university's Entra sign-in logs.

The error itself means that the host's auth broker can't complete. The guide names two things to examine: almost always, a sovereign-cloud account is hitting an app registered in the commercial cloud. Otherwise, Conditional Access may include the deprecated *Require approved client app* grant.